The connection check in the Claude Tag console, which the code of the gateway sample (anthropics/claude-tag-wif-gateway-sample) calls the registration test, posts to the gateway address twice with an empty body. One request carries a token for a control agent in the customer's organization, and it must get a 2xx response. The other carries a token whose subject names another organization, and it must get 401 or 403. Both probes have to receive the expected answer.